Priya runs operations at a small wealth management firm. She opened a pull request on Anthropic's GitHub repository anthropics/claude-for-financial-advisors, heard nothing back, and wonders whether she did something wrong.

She probably did not. The repository's CONTRIBUTING.md states in bold that "This repository is not actively maintained or monitored." Anthropic publishes Claude for Financial Advisors as a reference implementation, so pull requests and issues may go unanswered.

The contributing guide still has a use for her. It is addressed to anyone who forks or adapts the plugin, so if Priya builds her firm's own version, its layout conventions and design rules are written with her in mind. The same guidance applies to any pull request that does get reviewed, so a change she submits should follow it even though a review may never come.